**Organization policy: home of the rule that stops approval reuse**

A Claude Approvals organization policy is a policy file in a config repository whose rules apply across a GitHub organization. When one exists, the rule that stops earlier approvals from counting after a protected file changes belongs there, with `nested: inherit`, `org:` patterns, and no `reuse` key:

```yaml
    paths: ["org:*/REVIEW.md"]
    nested: inherit
    verdict: { claude: comments, seats: 1 }
```

Placing the rule in a repository's own policy file is risky, because it can replace a stricter organization rule.